**Q: I keep seeing "Unified Claude" mentioned. What is it, and can a Team plan use it yet?**

Unified Claude is the name for bringing chat and Claude Cowork together in one conversation. Before it, members picked one or the other when they began; with it turned on, they start a chat, and Claude carries on in that same conversation when a task needs code run or files handled. Anthropic's changelog on claude.com announced that Unified Claude is now generally available on Claude Team plans, so yes, a Team organization can use it. An admin controls it through the setting called "Chat and Cowork unified," found in Organization settings > Capabilities.